**Three queries outstanding: how many messages?**

Three database queries are waiting at the same pause, and your client has run them all. They go back in a single user message rather than three separate ones. In programmatic tool calling, the Claude API feature where Claude's code calls your tools through code execution version `code_execution_20260120` or later, every pending call is answered together. Nothing else may share the message, not even a short note of text. Its content is made up of `tool_result` blocks alone, three in this case.

```python
# Python: the final entry in messages
{
    "role": "user",
    "content": [
        {"type": "tool_result", "tool_use_id": "toolu_abc123", "content": "..."},
        {"type": "tool_result", "tool_use_id": "toolu_def456", "content": "..."},
        {"type": "tool_result", "tool_use_id": "toolu_xyz789", "content": "..."},
    ],
}
```